To add Open Targets Platform access for a team on a Claude Team or Enterprise plan, an Organization Owner works from the admin area. The owner opens Admin settings > Connectors and selects "Browse connectors", then picks "Open Targets" from there. Clicking "Add to your team" is the final step in adding the Open Targets connector.